A gateway may expect accounting or cost-allocation tags, such as an internal application ID, on the requests it receives. An admin deploying the Claude Office add-in can supply those tags without putting a header-injecting proxy in front of the gateway. When building the manifest with `/claude-for-msft-365-install:manifest`, from the claude-for-msft-365-install plugin, the admin passes a JSON object of extra HTTP headers as `inference_headers`:

```bash
inference_headers='{"x-application-id":"app123"}'
```

Every request the add-in makes to `gateway_url` then carries those headers. Deployments that connect directly to a cloud, with no gateway, ignore the setting.